**Q: We're mid-migration between APIs, so I added a line to my Agent Skill saying which one to use before and after the cutover date. That seems helpful, right?**

It's better to remove it. A Skill, the instruction package Claude loads when a task calls for it, should leave out information that will go out of date. A date-dependent rule is the typical bad case:

```markdown
If you're doing this before August 2025, use the old API.
After August 2025, use the new API.
```

Wording like this is time-sensitive and will become wrong. State the approach that applies now under a "Current method" heading, with no date condition attached. If the history is worth keeping, move it to a separate "Old patterns" section.